A site reliability engineer is deep in one Claude Code conversation and wants to get to the overview of all his sessions. Later, from a fresh terminal, he wants the same overview without starting from a conversation first. Agent view, the research-preview screen in the Claude Code CLI that lists every session as running, waiting on the user, or done, can be opened either way. From inside any session, pressing the left arrow takes him there. From the command line, he runs:

```
claude agents
```

Both routes open the same agent view, which Anthropic announced on May 11, 2026. The left arrow suits the moment when he is already in a session, and the command suits the moment when he is at the CLI prompt.